**Q: So we've got a huge backlog of product descriptions to rewrite, nobody needs them today, and the same long style guide goes into every prompt. Right now we just fire off regular Claude API calls. Are we overpaying?**

Probably, since that workload suits two cost-saving features that work together. The Batch API fits jobs that aren't time-sensitive, like your backlog. Prompt caching cuts the cost of context that repeats, like your style guide. Their discounts stack, and using the two features together brings significant savings compared with standard Claude API calls. When you estimate the caching part, look up the cache read price for the model you use, because that price differs from one Claude model to another.